After twenty minutes of answering Claude's questions about his site inspection reports, Kwame, a construction project coordinator, wonders what he will have at the end. Will it be advice that he must assemble himself, or something usable?

When a user builds a skill with Claude in Claude Cowork, the output is a skill folder that is ready to install. A skill is a reusable playbook that teaches Claude a specific kind of work. The folder holds SKILL.md, the instructions file, together with whichever supporting files the skill needs: assets (raw materials such as templates), references (examples of good output) and scripts (small pieces of code for repeatable steps).

Kwame installs the folder, and from then on he can find the inspection report skill among his skills.